A plan for a radio station's playlist annotator looked simple: send a request to Claude, inspect the headers, and only afterwards decide whether to download the body. The developer wrote it with `.with_raw_response`, the Anthropic Python SDK property that exposes the raw HTTP response, and expected the body to wait.

It does not wait. A call such as `client.messages.with_raw_response.create(...)` reads the full body when the request is made, so everything has arrived by the time the call returns. The one exception is a method that streams its result, as with `stream=True`.

To choose when the body is read, switch to `.with_streaming_response`, which must be used as a context manager:

```python
from anthropic import Anthropic

client = Anthropic()

with client.messages.with_streaming_response.create(
    max_tokens=1024,
    messages=[{"role": "user", "content": "Introduce a late-night jazz hour."}],
    model="claude-opus-5-6",
) as response:
    print(response.headers.get("request-id"))
    message = response.parse()
```

Here the body is read only at `.parse()`.